**Does retained data in an Enterprise Frontier Safeguards S3 bucket age out through lifecycle rules? What expires when?**

For retained data, the lifecycle rules in Claude Platform's Enterprise Frontier Safeguards (EFS) Terraform setup file expire only noncurrent object versions. No rule expires current objects under those prefixes. The periods are:

| Scope | Rule |
|---|---|
| `slab/`, `media/`, `safeguards-data/slab/`, `safeguards-data/media/` | Noncurrent versions expire after 3 days |
| `inventory/`, `safeguards-data/inventory/` | Inventory reports expire after 14 days, noncurrent versions after 3 |
| Whole bucket | Incomplete multipart uploads are aborted 7 days after initiation |
| Whole bucket | Expired delete markers are removed |

Transcripts and review files have separate rules, driven by the `transcripts_expiry_days` and `review_expiry_days` variables.